**Three Enterprise Frontier Safeguards features and their keys**

Customer-owned storage, customer-managed encryption keys, and use of models that normally require data retention without the data being retained are the features of Enterprise Frontier Safeguards. Anthropic's beta User Profiles API keys them as `storage`, `cmek` and `data_retention_exemption`. A key's presence does not signal approval, because each feature the caller's organization may read appears whether or not it is approved. Absence of a key likewise does not show that a feature is inactive, and unfamiliar keys should be ignored, since Anthropic may add features. These keys sit in the `features` map of `BetaUserProfileEfsProgram`.